Showing agent text early while ending on the correct final text takes two phases in Claude Managed Agents. First, the client opens a blank entry when `event_start` announces an ID, then adds each `event_delta`'s `delta.content.text` under the key `(event_id, delta.index)` and displays the growing result. Second, it throws that scratch text away when the buffered `agent.message` with the matching `id` comes in, displaying that event's content in its place. This approach to live previews is called accumulate-and-reconcile.